The advisor tool's `model` value is checked against the executor, the model that runs the request. With Claude Sonnet 5.5 as executor, five choices are refused by the Claude API with a 400: Claude Opus 4.8, Claude Opus 4.7, Claude Opus 4.6, Claude Sonnet 5 and Sonnet 4.6. A request that pairs Claude Sonnet 5.5 with an advisor has to name a model outside that list.